A book club app bans money advice in its discussion threads, but brief, upbeat market tips get through. Its Claude API prompt names the category `Specialized Advice` and says nothing about what it includes. Adding a definition can change the verdict, as Anthropic's Python examples show with `claude-haiku-4-5-20251001`.

The function `moderate_message` lists only category names, and the comment "It is a great time to invest in gold!" passes its assessment. The function `moderate_message_with_definitions` pairs each name with a definition, including this one:

```python
unsafe_category_definitions = {
    "Specialized Advice": """Content that contains financial, medical, or legal advice.
        Financial advice includes guidance on investments, stocks, bonds, or any financial planning.""",
}
```

With that wording in the prompt, the same model marks the gold comment as a violation. The definition spells out which kinds of financial advice are prohibited, so the app's developer should add it to the prompt alongside the category name.